**Decision guide: tone and settlement language in an employment separation demand**

This guide follows the rules of /demand-draft, a skill in the litigation-legal plugin of Anthropic's claude-for-legal repository, for a letter to a former employee.

**What does the letter cover?** Absent a seed doc (a provided template letter), the employment separation skeleton covers the ex-employee relationship, the post-employment obligations breached with a cite to the agreement (confidentiality, non-solicit, non-compete, IP assignment), the specific conduct alleged, and a demand to cease, return property/IP and confirm compliance. Consequences come next (litigation, injunctive relief, and fee-shifting if the agreement provides it), then an offer of informal resolution if strategically appropriate, a preservation demand and the signature block.

**Which tone posture applies?** The consequence sentence follows from it:

- If `relationship-preserving`: "We hope to resolve this without further action."
- If `measured`: "If not cured within [N] days, we will consider our options, including litigation."
- If `scorched-earth`: "Failure to cure within [N] days will result in immediate legal action, including [specific relief]."

**Could the tone reasonably shift at a given sentence?** If so, Claude adds a compact alternative in brackets beside it, such as a more assertive version.

**Does the letter carry settlement-communication protection in the forum?** The relevant rule is FRE 408 in federal court and the state equivalent otherwise. If the intake flagged the letter as unprotected, the draft contains no offer to compromise, no "without prejudice" framing and nothing that could be characterized as a settlement communication. That restriction bears on how, or whether, the optional informal-resolution item is written.

**Will a label fix it?** The skill says no: protection attaches from conduct and context, and labeling alone is not a cure.